An event-planning agent uses Claude Opus 5.6 and a set of tools to compare wedding venues. Its Ruby developer has been writing "please keep the whole job to about 64,000 tokens" into the prompt and would rather state that number as a proper request setting.

The Claude API has a beta feature for this, the task budget, which expresses a token total for the task. In the Anthropic Ruby SDK it sits inside `output_config` as `task_budget: { type: :tokens, total: 64_000 }`, with 64,000 being just this example's figure. Since the feature is in beta, the call goes through `client.beta.messages.create` and lists `task-budgets-2026-03-13` in `betas:`, an argument that only `client.beta` methods accept.

```ruby
response = client.beta.messages.create(
  model: :"claude-opus-5-6",
  max_tokens: 16000,
  output_config: { task_budget: { type: :tokens, total: 64_000 } },
  tools: [...],
  messages: [...],
  betas: ["task-budgets-2026-03-13"]
)
```